**MCP Apps and automated review**

MCP Apps are MCP tools that carry a UI widget. An automated reviewer, whether a CI job or an agent, can examine one with the MCP Inspector by splitting the work in two. Every check that returns JSON goes through the Inspector's CLI. A browser is opened for one purpose only, which is inspecting the widget as it renders.